Proactive, Concise, Explanatory, and Learning are the four built-in output styles that Claude Code offers besides Default. An output style is a set of instructions for Claude's role, tone, and response format. Each of these four keeps the Default style's standard instructions for completing software engineering tasks and adds its own instructions on top, so none of them replaces the engineering instructions.